**Q: I assumed Anthropic's launch-your-agent skill would make me set a spending cap when we reach "what must it never do?" Is that one of the steps?**

No, the interview has no spend-limit step. The skill, from the GitHub repository anthropics/launch-your-agent, tells Claude to mention once that a run costs cents and move on. Question 6 of the founder interview handles two boundaries as quiet defaults. One is the iteration bound. In Claude Managed Agents the Outcome defines what "done" looks like, and its `max_iterations` (default 3) is the built-in stop condition. The other is behavioral never-dos such as "never contact anyone" or "never present guesses as facts", which get written right away as lines in the agent's `system` prompt.